**Q: What URL do I hit to see my org's plugin marketplaces, and will it work for a regular Console account?**

Send a GET request to `https://api.anthropic.com/v1/organizations/plugin_marketplaces`. This is the List Plugin Marketplaces endpoint of the Claude Plugins API, found in the beta part of the Claude API. It returns the marketplaces that Plugins live in, both the organization's own and its members' personal ones, newest first.

It won't work for a Console account. The Plugins API is open to Claude Enterprise organizations only. Claude Platform (Claude Console) organizations can't use it, and neither can organizations that have HIPAA readiness enabled.